A generic name such as "send-email" is the kind of name to avoid when writing an action template for Anthropic's email-agent demo in claude-agent-sdk-demos. Each template, a TypeScript file behind a one-click chat button, should instead carry a specific name like `send-payment-reminder-to-acme.ts`, fit the vendors, customers, teams and processes the user really deals with, and give its parameters clear types and descriptions. These points come from the best practices of the demo's action-creator skill, under the headings User-Specific Templates, Descriptive Naming and Rich Parameter Schemas.